When a team writes down how retention and controls behave in its Amazon Bedrock deployment, AWS is the party to ask for specifics. Copying the description straight from Anthropic's guide could introduce errors, because some controls and data retention can work differently on Bedrock than the guide says. The possible mismatch is tied to release stage: Enterprise Frontier Safeguards (EFS) on Bedrock is in beta, and differences can exist during that period.